**Requirements for running an MCP server locally for Claude**

Two conditions apply when you want Claude to use a Model Context Protocol (MCP) server running on your own machine as an installed local connector: you use the Claude desktop app, and you're signed in to claude.ai. That kind of local connector is called a desktop extension, and it is one way to use a server that the Connectors Directory doesn't list.